Marking a checkbox on a non-fillable PDF form depends on telling the label apart from the box itself. Words like "Yes" and "No" are label text and stay outside the entry bounding box, which should enclose the small square (□) and nothing more. That square can appear on either side of its label, left or right. Claude is given this rule in the visual analysis step of FORMS.md, which belongs to the research-agent pdf skill in the anthropics/claude-agent-sdk-demos repository.